**Data Anthropic can't recover after key deletion**

Anthropic has no way to recover data protected by an organization's own key once that key is deleted. Nor can the organization reverse its decision after attaching the key to a Claude Platform workspace, so the workspace ID and key ID are worth double-checking before the Admin API attach request is sent. These two limits apply to the customer-managed encryption key feature, abbreviated CMEK.